**Every Claude model rejects the same sampling field**

If a request fails with a 400 error on each Claude model you try, and the body includes a sampling parameter, look at the API version before the model. A value such as the one below is valid for Claude Opus 4.6 on version `2023-06-01` without thinking:

```json
{"temperature": 0.5}
```

Under `2026-10-21`, no model takes it. That version refuses `top_k` and `top_p` in the same way, so the fix is to remove all three fields from the request.